The nda-review skill, part of Anthropic's commercial-legal plugin in the GitHub repository anthropics/claude-for-legal, instructs Claude to redline at the smallest possible granularity. A redline is a marked-up set of proposed edits to a contract, and the skill treats it as a negotiation artifact, not a rewrite. Claude is told to default to the smallest edit that achieves the team's playbook position, meaning the stance the legal team has recorded for that term. The skill sums up the rule as "When in doubt, smaller."